**I'm new to home care. What did agencies do, before tools like Zingage, when a caregiver called in sick for a night shift?**

A manager got out of bed. As Anthropic's Zingage case study describes it, the manager checked the electronic medical record (EMR) by hand for available replacements, called ten caregivers one by one, got seven voicemails, and then documented the entire process for Medicaid compliance. Zingage CEO Victor Hunt put a price on the arrangement: "Agencies had managers sleeping next to their phones, running five-person on-call rotations costing $300K or more per year just to fill last-minute call-outs." Zingage, which runs on Claude, automates that coordination.